**All roles or one role: choosing the call**

Whether you already hold a role ID decides which Claude Compliance API endpoint fits. Without one, page through everything an organization defines at `GET /v1/compliance/organizations/{org_uuid}/roles`, which covers one organization per request and is named List Compliance Roles. With an ID in hand, fetch just that record through Get Compliance Role. The scope requirement is identical for the two calls: the Compliance Access Key must carry `read:compliance_org_data`.